Microsoft, Uber, HubSpot and Zendesk are among the large enterprises that Anthropic's Claude Platform case study lists as customers of Lovable, a startup whose product generates apps from plain-language descriptions. Big companies are one part of the user base described there. Anthropic's account says that Lovable also serves founders without a technical background and teams of every size.